**Q: Just confirming: posting a comment in Canopy takes only the issue ID and the text, and blank comments are rejected?**

That's right. The Canopy build plan, the app specification in Anthropic's archived riv2025-long-horizon-coding-agent-demo repository, gives `CreateCommentSchema` two required fields: a UUID `issueId` and a `body` of at least one character, so an empty string fails. The full `CommentSchema` adds an `id`, an `authorId`, an `isEdited` flag defaulting to false, and the `createdAt` and `updatedAt` timestamps from `TimestampFields`.

```typescript
export const CreateCommentSchema = z.object({
  issueId: z.string().uuid(),
  body: z.string().min(1),
});

export const CommentSchema = CreateCommentSchema.extend({
  id: z.string().uuid(),
  authorId: z.string().uuid(),
  isEdited: z.boolean().default(false),
}).merge(TimestampFields);
```